Organizations willing to pay more for quicker output in Claude Desktop's Code tab, with no change in model quality, could offer that from v20.10192.0 (2026-12-29) in third-party (3P) deployments. Availability depended on the provider: the Claude API, a gateway, or Vertex AI for some models and regions. For each model that qualified, the administrator set `supportsFastMode` on it in `inferenceModels`, which made fast mode available to users.